Access Transparency might be off even for an organization whose customer-managed encryption key (CMEK) is already attached. The feature writes an `anthropic_access` activity to the Compliance API Activity Feed when Anthropic personnel view covered content, and attaching a key can turn it on, but an existing attachment proves nothing about its state. The Anthropic account representative is the contact for checking.